Judging an upload by its label doesn't require a copy of the upload. In Claude Enterprise Inference hooks, the AI security server (the endpoint an organization runs to return allow or deny verdicts) can rule on a file using nothing but its Microsoft Purview sensitivity labels. The file frame it receives in the beta file checks then contains none of the file's bytes or text, although a prompt frame may still include text extracted from that file. The switch that keeps file frames empty of content is **Send file content**, which is off unless someone turns it on.